Twenty to thirty minutes with no commit is expected at the start of a run, because the agent first builds up a large batch of files. Pushing begins only after commits appear, and a post-commit hook together with a background push loop takes care of it. This timing is documented in the CLAUDE.md of the riv2025-long-horizon-coding-agent-demo, an archived project whose key config, dated 2026-02-26, names `us.anthropic.claude-opus-4-6-v1` as the agent's model.